**The Unsettled Questions of MCP Tool Annotations**

Tool annotations in the Model Context Protocol (MCP) are hints attached to a tool. The current set has four members: `readOnlyHint`, `destructiveHint`, `idempotentHint` and `openWorldHint`. The MCP Tool Annotations Interest Group (IG) studies whether this model is enough, and its charter, first dated 2026-04-20, names several questions that it treats as open.

Two of those questions concern new kinds of annotation. The first is whether the protocol should gain runtime annotations, which are annotations whose values change from one invocation to the next. The second is whether MCP should add tool *response* annotations. The charter frames both as questions about what should be added to the protocol, so neither is presented as a settled feature.

A third question concerns vocabulary size. The group asks what the right granularity is, with two ends of a range in view: a few well-defined hints on one side, and a richer, extensible vocabulary on the other.

Readers should keep the group's status in mind. As an Interest Group, it produces recommendations, not binding decisions. Any specification change goes through the SEP process, the proposal route for changing the MCP specification. The group also describes its discussion agenda as non-exhaustive and expects it to evolve as new areas of interest appear, so the list of open questions may grow.